An agent built with Managed Agents on Amazon Bedrock can be made to spend more or fewer tokens on its text, tool calls and thinking if it runs a supported model. Those are Claude Opus 5.6, 5.5, 5, 4.8, 4.7, 4.6 and 4.5; Claude Sonnet 5.6, 5.5, 5 and 4.6; Claude Fable 5.2, 5.1 and 5; Claude Mythos 5.2 and 5.1; and Claude Haiku 5.5. Claude Mythos 5 is absent from this list. The setting that does this is `effort`, placed on the agent's model object or in a session's model override.